`claude_project_id` and `tags.claude_project[cost_code]` are the group-by values that shape the rows of a Usage and Cost Analytics API cost request (beta, Claude Enterprise). `cost_code` stands for your own project tag key.

```python
# One total per project tag value
group_by = ["tags.claude_project[cost_code]"]

# One total per project
group_by = ["claude_project_id"]
```

These Python lists show what remains after one value is removed from a request that had both. Removing both leaves a single row that totals the whole range.